**Q: Our platform team just put a proxy in front of Claude Code. Does anything about our Claude Enterprise key coverage need a second look?**

One thing does: telemetry. Claude Code on the CLI, including message content, is encrypted with your organization's customer-managed encryption key (CMEK). When Claude Code connects through an LLM gateway or proxy, meaning a custom `ANTHROPIC_BASE_URL`, CMEK does not apply to Claude Code's operational telemetry, which falls under Anthropic's key instead.

To turn that telemetry off, set the `DISABLE_TELEMETRY` environment variable to `1` in the environment where Claude Code runs. In a POSIX shell:

```bash
export DISABLE_TELEMETRY=1
```

Since your proxy setup already sets `ANTHROPIC_BASE_URL`, the same place is a convenient spot for this variable.